**Checklist, please: what edits turn a sync Python middleware into one that `AsyncAnthropic` will take?**

`AsyncAnthropic`, the async client in the Anthropic Python SDK, accepts only async middleware, so the conversion is mandatory. Declare the function with `async def` instead of `def`. Put `await` in front of `call_next(request)`, the call that forwards the request to the next handler. Then swap the types: `AsyncCallNext` replaces `CallNext`, and `AsyncAPIResponse` replaces `APIResponse`.

For a middleware that logs each request and its status, the body becomes:

```python
async def logging_middleware(request, call_next):
    print(f"-> {request.method} {request.url}")
    response = await call_next(request)
    print(f"<- {response.status_code}")
    return response
```

Annotations are omitted above. When you add them, use `AsyncCallNext` for `call_next` and `AsyncAPIResponse` for the return type.